**Reaching the Claude API from Bun, Deno or Nitro**

A developer who runs server-side JavaScript or TypeScript on something other than Node.js can still call the Claude API with Anthropic's library. Support on Bun starts at version 1.0, on Nitro at v2.6, and on Deno at v1.28.0, with later versions of each included. All three runtimes use the same library as Node.js projects do, the Anthropic SDK for TypeScript (`@anthropic-ai/sdk`).